**Q: Claude Code is excluded from the monthly API credits, so my `claude -p` scripts are excluded too, correct?**

Not necessarily; it depends on how you authenticate and who starts the run. The monthly API credits on Max, Ultra, and Team plans do cover `claude -p` and the Claude Agent SDK when you run them yourself using an API key from the Claude Console organization linked to your plan. That usage is billed as Agent SDK usage, which the credits include.

Two cases fall outside. Signing in with your Claude plan makes the usage count against plan limits instead. Runs launched by the Claude Code GitHub Action, an IDE extension, or the Claude desktop app are Claude Code usage and aren't covered, `-p` or not.